**Questions teams ask when moving an agent to Claude Fable 5**

*Our old setup ran at `xhigh`. Should it stay there?*
Not by default. On Claude Fable 5, effort is the main setting for trading intelligence against latency and cost, and `high` is the recommended starting point for most tasks. Keep `xhigh` for the workloads where capability matters most, and move routine work to `medium` or `low`.

*Won't `medium` or `low` be a step backward?*
Often it is not. Claude Fable 5 still performs well at its lower effort settings, and those settings frequently exceed what prior models achieved at `xhigh`. A level name is therefore not a fixed measure of quality across models.

*How do we know that the setting is too high?*
Two signs call for a reduction. One is a task that finishes but takes longer than it needed to. The other is a preference in how people work: if users want quick, interactive exchanges with Claude Fable 5, lower the effort.

*Does anything change for multi-agent systems?*
Yes. A subagent is a separate agent that receives a piece of work from the main agent, called the orchestrator. Claude Fable 5 dispatches subagents in parallel more readily than prior models did. The advice is to use them frequently and to tell the model explicitly when delegation is appropriate.

*Our harness waits for each subagent to return before continuing. Is that a problem?*
It is the less preferred arrangement. With Claude Fable 5, favor asynchronous communication, in which the orchestrator and its subagents exchange messages while work continues, over blocking until each subagent comes back.